**`capabilities.extensions` on a TypeScript MCP `Server`**

`capabilities.extensions` is where a TypeScript MCP server advertises that it can receive files from Claude. It appears in the second argument of the low-level `Server` constructor in `@modelcontextprotocol/server` 2.4.0, next to `tools: {}`. The key is `io.modelcontextprotocol/files`, the ID of the experimental File Uploads and Downloads extension, and the value for uploads is `{ upload: {} }`. Expect breaking changes to the extension.

```ts
const server = new Server(
  { name: "example", version: "1.0.0" },
  { capabilities: { tools: {}, extensions: { "io.modelcontextprotocol/files": { upload: {} } } } }
);
```